Deleting a Bundle credential has to happen in claude.ai, by an organization owner, when the organization has no access to the credential endpoints of the Claude Tag API. Trying the deletion through the API in that situation produces status `403` with the error code `claude_tag_credentials_not_enabled`. The Claude Tag API is in beta, and only Claude Enterprise organizations can use it.